**Where do the model and prompt go in Go's runner params?**

*I'm looking at `anthropic.BetaToolRunnerParams` and was about to set `Model` directly in the literal. Is that the layout?*

The documented layout nests it one level deeper. In the Claude Go SDK, `client.Beta.Messages.NewToolRunner` (beta) takes a `[]anthropic.BetaTool` slice and an `anthropic.BetaToolRunnerParams`. Inside the params, the `BetaMessageNewParams` field carries `Model`, `MaxTokens` and `Messages`. To build a user turn, wrap the text in `anthropic.NewBetaTextBlock` and hand that to `anthropic.NewBetaUserMessage`.

```go
runner := client.Beta.Messages.NewToolRunner(
	[]anthropic.BetaTool{calculateSum},
	anthropic.BetaToolRunnerParams{
		BetaMessageNewParams: anthropic.BetaMessageNewParams{
			Model:     anthropic.ModelClaudeOpus5_6,
			MaxTokens: 1024,
			Messages: []anthropic.BetaMessageParam{
				anthropic.NewBetaUserMessage(anthropic.NewBetaTextBlock("What's 48 + 19?")),
			},
		},
	},
)
```

`calculateSum` is a tool you defined earlier with `toolrunner.NewBetaToolFromJSONSchema`.